After a Zoom Phone call ends, an integration records the call notes or disposition and may also keep recording or voicemail links. Beyond individual calls, it watches for deprecations and applies endpoint and event mapping updates. The partner-built Zoom plugin for Claude, hosted in anthropics/knowledge-work-plugins on GitHub, places these duties at the end of the lifecycle in its phone skill. The note-saving work is the sixth stage, Post-call, and the deprecation tracking is the seventh and last, Operate.